A developer adding chart interpretation or form extraction to an app built on Claude does not have to hunt for a special image model. Whichever Claude model the app already calls can take pictures as input, whether that is `claude-fable-5-2` or an earlier release such as `claude-opus-4-5-20251101`. The feature behind this is called vision, and its model coverage is complete.